**What do `scan_pending`, `scan_failed` and `skill_name_taken` mean when I try to promote a plugin version in Claude Enterprise?**

They come from `POST /v1/organizations/plugins/{plugin_id}`, the Claude Enterprise Plugins API call that changes which version members are served.

- `409 scan_pending` or `400 scan_failed`: content scanning is on, and the version you named is not one members can be served.
- `409 skill_name_taken`: the plugin is in the library marketplace, and the version contains a skill whose name an organization skill now uses. Pick another version, upload one with the skill renamed, or remove the organization skill in claude.ai.

A `409` with no `error_code` is different: an upload to that plugin or another served-version change is still running, so retry shortly.